**Allowing design systems, Claude and connectors in Claude Desktop artifacts**

Administrators of Claude Desktop can decide three things about artifacts separately, each with a boolean. Artifact connectors are allowed through JSON `artifacts.connectorsEnabled`, whose MDM key for plist or registry deployment is `artifactsConnectorsEnabled`. Claude in artifacts is allowed through `artifacts.claudeEnabled`, known in MDM as `artifactsClaudeEnabled`. Design systems use the nested path `artifacts.designSystems.enabled`, which corresponds to `artifactsDesignSystemsEnabled`. The three switches shipped together in v19.9903.0 on 2026-12-10, and only the design systems key carried a beta label at that release.